**Worked Example: Deploying an In-House Extension to a Team in Claude Desktop**

Priya is an Owner of a Team plan organization that has enabled the desktop extension allowlist, which controls the desktop extensions members can use. (The allowlist is available to Owners and Primary Owners of Team and Enterprise plans.) Her engineers built their own extension as an MCP Bundle, a `.mcpb` file, and she wants the whole organization to have it.

She first opens the bundle's `manifest.json` and reads the `name` field. Every distinct MCPB or desktop extension needs a unique name, so she confirms that the value doesn't overlap with any existing MCPB.

Next she goes to Organization settings > Connectors > Desktop and clicks "Add custom extension". A filepicker opens, and she selects the `.mcpb` file. The extension shows up under Custom team extensions. One step remains: she clicks "..." and then "Add to team", which puts it on the allowlist and enables it for her team.

Marcus, one of the engineers, had installed the identical file by hand before the allowlist was switched on. His copy remains turned off after Priya's upload, because an extension installed from a file doesn't come back even when the same file is uploaded as a custom extension. Priya tells him to install the allowlisted copy from the in-app registry.

A colleague in a separate organization asks whether Priya's upload covers them too. It doesn't: an allowlisted custom extension is scoped to the specific organization and can't be used across others.